**What happens when a support chatbot's API call fails**

A failed Claude API request in Anthropic's Python support chatbot produces a string beginning "An error occurred:" as the return value of `process_user_input`. A turn can involve two requests, the initial one and the follow-up after a tool has run, so the check appears twice:

```python
if "error" in response_message:
    return f"An error occurred: {response_message['error']}"
```

```python
if "error" in follow_up_response:
    return f"An error occurred: {follow_up_response['error']}"
```

Both checks look for the dictionary `{"error": str(e)}`, which comes from the try/except around the SDK call in `generate_message`.